Priya, a bioinformatician, has three reservations about using AI. She would like help with analyses while keeping certain datasets to herself. She distrusts answers that arrive with no visible reasoning. And she wonders whether she could ever delegate a multi-step job and believe the output.

Those three worries match the learning goals of AI Fluency for Scientists, a beta course on Claude Academy. By the end, a learner should be able to get help analyzing sensitive data without sharing that data. A learner should also be able to request answers that can be checked, with the code, the assumptions and the sources laid out. The third skill is handing off an entire workflow and then testing whether the result deserves trust.